**Q: A coworker sent me their claude.ai export zip. Should I tick the memory box when I import it?**

Leave it cleared. In Claude Desktop 20.10192.0 or later, running in third-party (3P) mode against your organization's inference provider, the import wizard's **Review** step shows a **Bring Claude’s memory too** checkbox whenever the export contains memory. Select it only for an export that you made yourself, because Claude starts using the imported memory right away in your chats, tasks, and scheduled tasks.

The starting state depends on how you supplied the export. The checkbox begins selected if you signed in to claude.ai from the wizard, and begins cleared if you chose a downloaded file.